**Post-migration checks for `claude-fable-5-2`**

Switching to `claude-fable-5-2` from Claude Fable 5.1 calls for three follow-up checks. First, re-run the effort sweep, a comparison of effort levels (how deeply the model thinks), on your own evals. Second, establish new baselines for cost and latency. Third, review the system prompts, skills, and other instructions carried over from earlier models, such as lines that ask the model to think less.